Claude Code's model configuration variables let developers manually add gateway aliases that model discovery passes over. Discovery, the startup query to a gateway's `/v1/models` endpoint, keeps an entry only when its `id` contains `claude` or `anthropic`, matched case-insensitively. If a gateway serves Claude models under aliases containing neither word, those aliases don't match the filter, and the variables are the way to add them.